**Keeping style noise and guesswork out of a translation diff**

Two things were kept out of the comparison of the two TypeScript ports of toml 0.10.2's `encoder.py`: cosmetic differences and predicted outputs. Cosmetic differences were removed by running prettier over both ports and ignoring pure formatting along with the camelCase names of the scratch port, Translation B. Predictions were replaced by execution, with the Python original run alongside a faithful extraction of the string logic in the rulebook port, Translation A. This was the procedure of the run1-toml difference report in Anthropic's `code-migration-kit-with-claude-code` repository.